**I think Claude's Upwork plugin has tools for pulling up things like messages, profiles and rates. Have I got that right, and what are they called?**

You have. The Upwork plugin for Claude includes `upwork__get_messages`, `upwork__get_profile` and `upwork__get_rate_insights`, along with other lookup tools:

```
upwork__get_account
upwork__list_accounts
upwork__get_agency
upwork__get_job_posting
upwork__get_draft
upwork__get_upload_status
upwork__list_client_invitations
upwork__get_tool_help
```

Most of these names use `get` after the `upwork__` prefix, while two use `list`: `upwork__list_accounts` and `upwork__list_client_invitations`. Their names refer to accounts, agencies, job postings, drafts, upload status, client invitations and tool help, in addition to the messages, profiles and rate insights you asked about.